A language-tutoring app saves the identifier of the first reply in each lesson and reuses it for every follow-up. The second turn works and the third is rejected with a 400.

The app uses Message Threads, the beta feature of the Claude Messages API that holds a conversation server-side (header `message-threads-2026-08-12`). A thread is append-only, and each response `id` can be continued once. Reusing one returns `error_code` `thread_already_continued`.

The app should overwrite its saved identifier after each reply and continue from the latest one:

```json
"thread": {"type": "continue", "previous_message_id": "<latest response id>"}
```

Sometimes the latest response never arrives, for example when a stream drops before `message_stop` and the retry returns this error. With no newer `id` to use, replay: send the full conversation from the app's own copy, with `system` and `tools`, in a new request carrying `"thread": {"type": "create"}`.